**Q: If the recommended way to build an Agent Skill involves several participants, could I drop one and lose nothing?**

Each of the three covers something the others don't. You, the developer, bring domain expertise, such as knowing that test accounts must be excluded from a sales query. "Claude A," the Claude instance you author with, acts as the expert: it identifies what an agent needs and refines the Skill's instructions. "Claude B," a separate instance with the Skill loaded, does real work with it, and its struggles and unexpected choices reveal where the instructions fall short. Anthropic's recommended workflow relies on that combination so that changes to the Skill come from behavior you actually observed, not from assumptions about what might go wrong.